**Q: Which known PD-L1 binders did the Binder Gauntlet screen actually pick up?**

Beyond the PD-1 anchors, three scored well in the back-test of Anthropic's Binder Gauntlet skill on "all three", the mean ipSAE interface confidence across the screen's three programs. Avelumab's variable region (Fv), built as a single chain, scored 0.83 in heavy–linker–light order and 0.82 in light–linker–heavy order. The de novo binder DBL2_02 scored 0.81. The BMS-936559 Fv scored 0.64 and 0.68 in those same two orders. A fourth, the de novo binder DBL1_03, reached only 0.34 because the programs disagreed: 0.02 on fast ESMFold2, 0.66 on full ESMFold2 and 0.33 on Protenix. These are computed confidence values, not binding measurements.